Greta, a computational biologist, ran her new Claude skill for drafting methods paragraphs as a test. A skill is a set of written instructions that Claude opens when a job matches it. The paragraph feels slightly off, yet all she can think to type is "make it better." The more useful step is to do the improving herself: she copies the output into a document and edits it until it is the version she wanted, which gives her something concrete to show Claude afterwards. Her labmate Sam had the opposite result, a first output he wouldn't change at all. In that case there is nothing to edit, so the next move for Sam is to run the skill on something harder and judge that output instead.